**Q: I learn an API fastest by reading real requests. Is there somewhere in the Claude Console where I can run a prompt and see the exact call it made?**

A: Yes, the playground at platform.claude.com/playground does that. For each run it shows the full SDK request alongside the API response, so you can see how the call is built and then build with it yourself. It supports every Messages API parameter, and it comes with templates that demonstrate API features such as code execution and web search, which make good starting points if you haven't used those features before. Older tutorials may call this tool Workbench. Workbench became playground in the Claude Console on August 18, 2026.